Three of the four outcomes of an Enterprise Frontier Safeguards (EFS, beta) application are approvals, yet only one leads directly into EFS setup. In the Verification Portal, that one reads **Approved** next to **Finish setup**. If the whole company lacks access to the EFS terms, the page says **You're approved** with **Set up organizations**. If the applying organization is the one unable to accept them, it says **Setup isn't open for this organization yet**. Both of these call for **Contact support** to pursue EFS. A declined application or an ended approval is shown as **Not eligible yet**.